Accuracy moved no more than run-to-run noise at any setting when Anthropic compared the 5-minute and 1-hour durations of Claude's prompt cache. Extra requests that hold the 5-minute cache warm, called keep-alive requests, were measured too. To mimic a human taking time to respond, the experiment placed artificial pauses before some turns. The workload behind these results was a small agent that triages bug reports.